**Is it really only allow or deny for tools in Claude Code?**

*My understanding is that a tool in Claude Code is either allowed or denied. For a few tools I want something in between, where it checks with me every single time. Am I out of luck?*

That understanding is out of date. Claude Code 1.0.72, released August 11, 2025, added ask permissions. With them, you could have Claude Code always ask for confirmation before it used specific tools. The place to set this up is the `/permissions` command, typed inside a Claude Code session. Because ask permissions target specific tools, you pick which ones need your confirmation each time.